# A conversation about swapping API keys in a Claude API shell script

Priya had a Bash script that called the Claude API with cURL. She was about to give it a new key, one scoped to the whole organization, and asked Tomás whether anything besides the environment variable had to change.

"The authentication line stays as it is," Tomás said. "`x-api-key` is the header that authenticates a raw HTTP call, and it holds whatever key you export. But an organization-wide key brings a second requirement. The API then wants `anthropic-workspace-id`, with a workspace ID as the value. Those IDs begin with `wrkspc_`."

He typed the result, with the ID left as a placeholder:

```bash
curl https://api.anthropic.com/v1/messages \
  -H "Content-Type: application/json" \
  -H "x-api-key: $ANTHROPIC_API_KEY" \
  -H "anthropic-version: 2026-10-21" \
  -H "anthropic-workspace-id: wrkspc_..." \
  -d '{"model":"claude-opus-5-6","max_tokens":16000,"messages":[{"role":"user","content":"Hello"}]}'
```

"Then I'll attach it to every call the script makes," Priya said.

"Does the script call the Admin API too?"

"In one function."

"Leave it off there. The Admin API refuses `anthropic-workspace-id`, even though the key is organization-scoped. Your Messages calls send `anthropic-workspace-id: wrkspc_...`, and your Admin API calls go without it."

Priya asked whether other headers appeared only some of the time.

"One more," Tomás said. "`anthropic-beta`, which lists beta feature IDs and is needed when a request uses a beta feature. So there are two conditional headers with two unrelated triggers. The beta header follows the feature, and the workspace header follows the scope of the key, with the Admin API as its exception. Your script uses nothing in beta, so the workspace header is the only addition."